**A 403 reaches a handler written only for 404 and 429**

When code has dedicated clauses for not-found and rate-limit errors, a different Claude API status such as 403 still needs somewhere to land. Each Anthropic SDK chain therefore continues with a general clause for HTTP errors. Java catches `AnthropicServiceException`, C# catches `AnthropicApiException`, PHP catches `APIStatusException`, and Python and Ruby use `APIStatusError`. TypeScript first tests for `APIConnectionError` and only then falls back to `APIError`.

```ruby
begin
  # Claude API call
rescue Anthropic::Errors::NotFoundError
rescue Anthropic::Errors::RateLimitError
rescue Anthropic::Errors::APIStatusError
  # a 403 arrives here
end
```